The `read:analytics` scope, selected on a key created at admin.claude.com, lets a program report usage and cost across a parent organization. A parent organization owner or admin opens the API keys page (https://admin.claude.com/api-keys) under **Identity and access**, clicks **Create key**, names the key, and picks the scope. This parent-level key exists only with Centralized Management, and at least one organization under the parent must be on the Claude Enterprise plan.